Looking up a credential vault from a shell on the direct Claude API takes two values: the vault's ID, here in `VAULT_ID`, and an API key, here in `ANTHROPIC_API_KEY`. The ID goes into the path, and the key goes into the `Authorization` header after the word `Bearer`.

```bash
curl https://api.anthropic.com/v1/vaults/$VAULT_ID \
    -H 'anthropic-version: 2026-10-21' \
    -H 'anthropic-beta: managed-agents-2026-04-01' \
    -H "Authorization: Bearer $ANTHROPIC_API_KEY"
```

This curl call is the beta Claude Managed Agents operation Retrieve a Vault, `GET /v1/vaults/{vault_id}`.